**The Apps gateway admin page and open requests**

**Apps gateway admin** is an entry in Claude Desktop's account menu. Members of a Claude apps gateway's `admin_groups` see the number of open requests beside it. The requests come from users who clicked **Request more** to ask for more spend. On the page, admins raise the user's limit, raise the group's budget, or dismiss the request. The gateway doesn't send an email about a request.